**Thinking across the Claude 5 series**

Thinking, in which Claude reasons through a problem before answering, is supported on these Claude 5-series models on Claude Platform:

- Fable: `claude-fable-5-2`, `claude-fable-5-1`, `claude-fable-5`
- Mythos: `claude-mythos-5-2`, `claude-mythos-5-1`, `claude-mythos-5`
- Opus: `claude-opus-5-6`, `claude-opus-5-5`, `claude-opus-5`
- Sonnet: `claude-sonnet-5-6`, `claude-sonnet-5-5`, `claude-sonnet-5`
- Haiku: `claude-haiku-5-5`

The feature is also supported on `claude-mythos-preview`.